**Q: I have 5,000 prompts queued for the Claude Batch API, and I only want about 300 of them run in the US. Possible in one submission?**

Yes, one batch is enough. The Batch API supports the `inference_geo` parameter, which controls where model inference runs, and each request in the batch can carry its own value. Set `"us"` on the 300 requests and `"global"` on the rest.

The usual conditions still hold. `inference_geo` works on Claude 4.6 and later models, and earlier models return a 400 error if it's included. US-only inference is priced at 1.1x the standard rate, while global routing uses standard pricing. If your workspace restricts geos through `allowed_inference_geos`, both values need to be in that list.